**Q: What is GC Wealth hoping to get out of Nevis?**

GC Wealth is looking for a large cut in manual work. Dave Breslin, the firm's Executive Vice President, is quoted in Anthropic's case study on Nevis, a Claude-powered AI platform that automates administrative tasks for financial advisors. "We expect Nevis to eliminate thousands of hours of manual work across the firm," he said. He also described where the time would go: "That will free up advisors to spend more time with clients and less time on routine operational tasks." Breslin stated both as expectations for the firm as a whole, not as measured results.